**Q: I keep pasting the same shell functions into several parts of my Claude Code plugin. How do I share them?**

Put the common code in a `lib/` directory at the plugin root and have the components use it from there. The plugin-structure skill (plugin-dev plugin) calls this the shared resources pattern. In its example, the `test.md` command, the `tester.md` agent and the `pre-test.sh` hook script all rely on `lib/test-utils.sh`. A bash script loads the file through `${CLAUDE_PLUGIN_ROOT}`, the variable used for portable path references:

```bash
#!/bin/bash
source "${CLAUDE_PLUGIN_ROOT}/lib/test-utils.sh"
run_tests
```

The benefits the skill lists are code reuse, consistent behavior and easier maintenance.